A smart-home hub written in Lua posts to the Claude API with a plain HTTP library to phrase spoken reminders. After a failure it resends instantly and without end, which turns one 429 into hundreds.

The Claude SDKs time their retries in a specific way. If the response has a `retry-after` header, the SDK waits as long as it says. Without the header, it uses exponential backoff, meaning progressively longer waits, from 0.5 to 8 seconds.

Code that uses no SDK gets none of this and must supply it. The hub should do four things:

1. Read `x-should-retry` (`true` or `false`) and obey it when present.
2. Wait as long as `retry-after` says when present.
3. Otherwise back off between attempts.
4. Stop at a retry limit.

The limit matters for 429s, since one caused by the monthly spend cap keeps failing until access resumes.